A civic-tech volunteer is building a town-council tracker with two chores. One is summarizing meeting minutes posted at known addresses. The other is working a calendar page that stays blank until its scripts run, then needs a committee picked from a filter.

These chores call for different tools on Claude Platform. For the minutes, the web fetch tool is lighter, and the web search tool covers finding sources on the web. Both are server tools: the API runs them, so the volunteer has no browser to operate.

The calendar meets both reasons to choose the browser use tool: it builds its content with JavaScript, and the task means acting on the page. Adding `{"type": "browser_toolset_20260801"}` to `tools` in a Messages API request enables it, and the tracker then has to run the browser and execute each call itself.